**Claude's reply sometimes ends mid-sentence. How do I distinguish a cut-off answer from a finished one?**

The `stop_reason` field in the Claude API response separates these cases. A value of `end_turn` tells you Claude completed its response naturally. With `stop_sequence`, generation ended because it reached a custom stop sequence. The value `max_tokens` means the output ran into the request's `max_tokens` limit, which is the one to look for with an answer that breaks off.

For `max_tokens`, the fix is to raise that limit or to use streaming. In the Python SDK, the check on a returned `response` is short:

```python
if response.stop_reason == "max_tokens":
    print("Hit the limit: increase max_tokens or use streaming")
```